**Q: Home is Enterprise-only and still in beta, right? We're on Team.**

Neither part is right. The claude.com changelog lists Home, the admin page that shows an organization's next steps, as generally available, so it is not a beta feature. It also covers both plans, which means a Team organization like yours is included alongside Enterprise. The changelog's wording is: "Home is generally available on Team and Enterprise plans, rolling out from December 14." December 14 is given as the date the rollout starts. For an admin on either Claude plan, Home is the single page that shows what to do next for the organization.